Amara, a site reliability engineer, is often pulled away mid-task. She wants to start a long configuration audit in Claude Code without losing it if she has to break in partway through.

Interruption has a different effect on each way of running multi-step work in Claude Code. Interrupting subagents (workers Claude spawns) restarts the turn, and the same goes for skills (instructions Claude follows). With an agent team, a lead agent supervising peer sessions, the teammates keep running. A dynamic workflow, which is a script that a runtime executes in the background, is resumable in the same session.

For an audit she can halt and pick up again, Amara should use a workflow and stay in that session. In the `/workflows` progress view, `p` pauses or resumes the run. On the Pro plan, the feature must first be turned on in `/config`.